Writing a system prompt for a permit-filing agent on `claude-opus-5-5`, a contractor-software developer wants to quote the exact confirmations Claude gets after tab actions. Her executor never writes those sentences, so she can't find them in her code.

The API generates them for the browser use tool (`browser_toolset_20260801`) when the executor returns a successful result holding a `browser_state` block, its report of open tabs:

- `switch_tab` yields `Switched to tab {tab_id}`.
- `close_tab` yields `Closed tab {tab_id}`.
- `new_tab` yields `Created new tab with tab_id: {tab_id}, URL: {url}. It is now the current tab.`

The values have different origins. For switching and closing, the identifier comes from the call's own `input.tab_id`. For a new tab, the identifier and URL come from the entry in `tabs` marked `active: true`, so that flag must sit on the tab just opened.